**I'm new to enterprise auth for MCP. I keep reading that one system hands out a grant and another checks it. Which of those does Descope do?**

Descope does both, and each role is listed as Available. The grant you're reading about is the ID-JAG, short for Identity Assertion JWT Authorization Grant, used by the MCP Enterprise-Managed Authorization extension.

On the handing-out side, Descope's Agentic Identity Hub issues ID-JAGs for agents through token exchange. On the checking side, Descope acts as the MCP server's authorization server: it validates incoming ID-JAGs against per-tenant trusted issuers, and it returns Descope access tokens. The flow allows a single product to fill both roles, and Descope is one of the products documented that way.